A code reviewer might flag a log line that reads an underscore-prefixed attribute from a Claude API response. In one case with the Anthropic Python SDK the line is correct as written. The attribute carries the `req_`-prefixed identifier copied from the `request-id` header, which is the value to record for failure reports sent to Anthropic. It is present on every response object and is public in spite of its spelling. Its name is `_request_id`.

```python
message = client.messages.create(...)
print(message._request_id)
```